**Briefing for a Team Reviewing Ad Library by Markifact**

*What it is.* Ad Library by Markifact is a Claude marketplace plugin for searching the Meta Ad Library and other ad libraries in Claude. The marketplace shows Markifact as its maker.

*Developer status.* The plugin carries the developer tier Verified. In the marketplace's wording, "Verified plugins come from developers whose identity Anthropic has verified."

*Where it is filed.* The plugin appears in the Marketing category and in the Websites category.

*What it connects to.* Among the included components is a connector called Markifact. The address it connects to is api.markifact.com.

*Which skills come with it.* There are two, `ad-library` and `getting-started`. The first handles the searching of public ad libraries.

*How new users learn it.* The `getting-started` skill is provided for onboarding, or for guidance on the plugin's workflow. It teaches three things about the Markifact plugin: how to discover and run marketing operations, how to select connections and accounts, and how to work with files.

*A point to keep straight.* Although `getting-started` covers the selection of connections and accounts, Markifact's listing for Ad Library by Markifact states that no ad account connection is needed.